In a CAD application's assistant on Claude Opus 5.5, a rendering plugin finishes loading a few turns into the chat, and the code simply pushes its tool onto the list. From then on, earlier `thinking` blocks fail the Claude API's prefix check, which under preserved thinking requires the conversation before each block, tools included, to be unchanged. The break is named `tool_set_changed`. A late MCP server, a disconnected provider or a permission change triggers it the same way.

The cleanest fix is to declare the full tool set in the first request. When a tool really is unknown until later, append its definition with `defer_loading: true`, which is safe while the tool is unreferenced, and announce it with a `tool_addition` in an appended `role: "system"` message. Never append it as a regular tool. Models without mid-conversation system messages, such as Claude Sonnet 5, do not accept `tool_addition`.